When Claude works through a problem before replying, an application on Claude Platform does not have to wait for the final answer to show something. It can put a summarized version of that reasoning on screen piece by piece as it comes in, and present the answer afterward. This is done by streaming a thinking summary. Billing does not depend on whether the text is shown, because the full thinking is charged with any `display` value.